**Response forms in Claude, and inline visuals**

Inline visuals are one of five forms a Claude response can take. The others are plain text in the chat, which is the default, artifacts (work products opened beside the chat), downloadable files, and cards (ready-made answers to everyday requests). An inline visual is a diagram, chart or interactive explainer drawn inside the response itself, next to the words. Requests such as "show me how this works" or "chart this data" bring one up. Claude picks whichever form the task calls for, and the user steers it.